**Q: We want an agent to work toward one goal over a whole weekend. Would Claude Fable 5 hold up better than Claude Opus 4.8 for that?**

Long-horizon autonomy, meaning the ability to keep working usefully toward a goal over an extended period, is one of the areas where Claude Fable 5 improves on Claude Opus 4.8. Claude Fable 5 sustains productive output over long stretches and completes multiday, goal-directed runs. Its instruction retention across long, complex tasks is strong, which matters when the rules you set at the start have to hold for the whole weekend.

For a run of that length, consider checking on progress asynchronously, for example with a scheduled job, so your harness isn't blocked waiting on it.